**Waiting time is spent time for a workflow run**

Every stretch that a workflow run sits paused or waits for your client brings it closer to its end. In the Claude Managed Agents beta, a workflow run executes an agent-written program that runs many agents, and it may last only up to its lifetime limit, which the agent can set at the start. A run left paused at the session's budget, for instance, can run out of lifetime without resuming. Its `result` is then an `error` whose type is `timeout_error`.